**Saving chunks with their Claude summaries as JSON**

Keeping a chunk's link, heading, original text and Claude-written summary together takes one JSON object per chunk, with the keys `chunk_link`, `chunk_heading`, `text` and `summary`. Once every chunk has been processed, the whole list goes to disk in Python like this:

```python
with open(output_file, "w") as f:
    json.dump(summarized_docs, f, indent=2)
```

That four-field layout is the record format for summary-indexed chunks in Anthropic's Claude Cookbook guide on retrieval augmented generation, published July 2, 2024.